**I'm tidying up old Claude Code group configurations. Since there's version history, I assume I can bring one back if I delete the wrong thing?**

That assumption would cost you the settings. Once deleted, a group configuration can't be restored, and the same goes for the catch-all, the configuration for members who match no group configuration. The version menu in Claude Code server-managed settings, found on a configuration's **Advanced** tab beside `settings.json`, helps you roll back a configuration that still exists. Before you delete anything in **Organization settings > Claude Code > Managed settings** on claude.ai, open the configuration and copy its settings so that you have them if you need to add it again. Group configurations require an Enterprise plan.